**`page` and `next_page` in List Bundle Credentials**

`page` is an optional string query parameter of List Bundle Credentials, a beta Claude Tag endpoint of the Claude API. It takes a cursor copied from the `next_page` field of a previous response. The cursor is opaque, which means it is passed back as received and not built or interpreted by the caller. When `next_page` is null, the response is the last page.

```
GET /v1/organizations/claude_tag/bundles/{bundle_id}/credentials?page={next_page}
```